`anthropic-version` and `x-api-key` are the two headers listed for List Compliance Groups, the Claude API endpoint at `GET /v1/compliance/groups`. Both take string values, but they differ in whether a request needs them: `anthropic-version` is required, while `x-api-key` is optional. An example of the required header is `anthropic-version: 2026-10-21`.